**Someone on my team said the CLAUDE.md Management plugin has well over a quarter of a million installs. Is that accurate?**

Yes. The Claude marketplace listing for CLAUDE.md Management showed 287,247 installs, which is above a quarter of a million. That number is the count displayed on the listing at claude.com/marketplace/plugins/claude-md-management at one point in time. The plugin being counted provides tools to maintain and improve CLAUDE.md files: the claude-md-improver skill audits their quality, and the `/revise-claude-md` command captures learnings at the end of a session.